**An insurance claims bot that fakes its optional fields**

To get a large claim form accepted on Claude Sonnet 5.5, a developer made optional fields required and filled them with "N/A". She also merged several tools into one to keep the count down. She wonders whether these tricks are still needed.

On Claude Sonnet 5.6, the schema complexity limits for structured outputs and strict tools (tools marked `strict: true`) are higher than on Claude 5.5 and earlier models. One request can carry 256 strict tools, up from 20. The limits on optional parameters and on union-type parameters, which accept more than one type, don't apply. She can restore true optional fields and split the merged tools apart.

The other JSON Schema limitations remain in force, and most keywords outside JSON Schema return a 400 error on Claude Sonnet 5.6. Changing a tool's schema in a running conversation also counts as an edit to earlier turns.